A head of engineering at a logistics company has three AI agents working in a pilot, and her board wants to know when they can handle real customers. She worries that nobody can see how the agents behave once they touch the rest of the application, so she browses the Claude Marketplace for something that watches them. Under the category AI Observability she finds Datadog Agent Observability, which carries the label "Powered by Claude". Datadog's one-line pitch for it reads: "Ship and run production-grade AI agents with confidence across your entire app stack." The wording covers both of her concerns, getting agents released and keeping them running afterward, and it takes in the whole application stack as well as the agent. The product is available through the Claude Marketplace.